Subclasses of `Anthropic::BaseTool` have three parts in the Claude API's Ruby SDK. `doc` sets the tool description, `input_schema` names the class that declares the expected parameters, and `call(input)` runs the tool. The SDK converts these declarations into the appropriate JSON schema format automatically. Such classes are used with the SDK's tool runner, a beta helper that executes tools when Claude calls them. `CalculateSumInput` below declares the integer fields `a` and `b`.

```ruby
class CalculateSum < Anthropic::BaseTool
  doc "Add two numbers together"
  input_schema CalculateSumInput

  def call(input)
    (input.a + input.b).to_s
  end
end
```